In rare cases, a Claude Sonnet 5.6 response made with structured outputs or strict tool use doesn't conform to the requested schema. Parsing that JSON or executing that strict tool call should therefore wait until the application has looked at the stop reason. Amazon Bedrock signals the problem with an error, while the Claude API can mark the response with a value that Claude Sonnet 5.5 doesn't produce:

```text
schema_enforcement_failed
```